**An answer that ends mid-sentence under the streaming tool runner**

An agent finishes its tool calls and begins a long written summary, which is cut off before the end. In the beta tool runner of the Claude API's Python SDK, running with `stream=True`, this case differs from unparseable tool input, which raises `ValueError`. The partial text is treated as the result: it is the final message, available through `get_final_message()` on the turn's stream.

```python
for stream in runner:
    last = stream.get_final_message()
print(last.stop_reason)
```